**Does an old checkpoint of the Access Transparency log "expire" when the signing key is replaced? I've been treating them like certificates.**

Checkpoints don't lapse that way. A checkpoint is a signed commitment to the contents of your organization's transparency log (a beta feature), and a planned key rotation leaves both kinds you may hold usable.

A saved checkpoint, the one your next run starts from, stays a valid starting point, because the append-only proof from it to a newer checkpoint does not depend on which key signed it. An archived checkpoint keeps verifying against the verifier key set, since earlier keys stay listed there after a planned rotation. If you check an archive with `axt-verify` and a retired key signed it, supply it through `--from-trusted` rather than `--from`.